**Q: Just cloned anthropics/anthropic-cli. Setup steps?**

Two scripts, run in this order, prepare the repository for development of `ant`, the Claude Platform CLI:

```sh
$ ./scripts/bootstrap
$ ./scripts/lint
```

Start with `./scripts/bootstrap` and follow it with `./scripts/lint`. Together they install every dependency that the project requires and build the CLI. These are the environment setup steps given in the CONTRIBUTING.md file of anthropics/anthropic-cli, so the lint script belongs to first-time setup alongside the bootstrap script.